Transcripts from a Claude Managed Agents session (beta) stay stored until the developer deletes them, since a session is a stateful resource. The matching data retention status is that Managed Agents is not eligible for ZDR, short for zero data retention. Only one configuration falls outside that rule, namely self-hosted Managed Agents operating under Legacy ZDR; other setups remain ineligible.